To produce a multi-page PDF, the agent in Anthropic's "Ship Your First Managed Agent" workshop can use `matplotlib.backends.backend_pdf.PdfPages`, since Python, matplotlib and pandas are installed in its sandbox. It can also turn to pandoc and LaTeX, which are present too. Speed decides the choice: the agent is to pick the tool it can work with fastest. This description of the sandbox, and the advice on choosing, come from the postmortem-report skill.